**One handler for all 5xx responses**

To log a 500, a 504 and a 529 from the Claude API in one place, use the SDK construct that spans every 5xx status. Order matters if one of those statuses needs special treatment: its narrower class or pattern goes above the range handler, or the range handler takes it. In Rust the range test is `error.is_server_error()`. Ruby rescues `InternalServerError`, while Java and PHP catch `InternalServerException`.

```rust
match err {
    CallError::Api(error) if error.is_server_error() => { /* any 5xx */ }
    CallError::Api(error) => { /* other error responses */ }
    _ => {}
}
```